**`PreToolUse` and `PostToolUse` hook events**

The event of a Claude Agent SDK hook sets the moment at which its callback function runs. `PreToolUse` is the event that fires before a tool call. `PostToolUse` is the event that fires after a tool call succeeds. Both events are available in the Python and TypeScript SDKs, and the event name is the key under which hooks are registered in the `hooks` option.